A legal department administrator is tired of case folders named three different ways by three different lawyers, and of two cases ending up with the same label. The `/matter-intake` skill in the litigation-legal plugin from anthropics/claude-for-legal applies one naming rule.

Each matter gets a slug, a short identifier generated from the matter name. It is lowercase, uses hyphens, and puts the year at the end. The skill's illustrative examples are `acme-v-us-2026`, `employment-smith-2026` and `ftc-inquiry-2026`.

The skill tells Claude to confirm that the slug is unique in `_log.yaml`, the portfolio's matter log, before writing anything. The slug then names the matter's folder, `matters/[slug]/`, which holds `matter.md` and `history.md`.